**Am I right that the Sprites MCP server can start and stop services and pull their logs? How many service tools are there in total?**

Yes, and there are six. The Sprites plugin in the Claude marketplace, which lets Claude manage persistent Linux computers called Sprites, lists these service tools on its MCP server:

- `service_create`
- `service_get`
- `service_list`
- `service_logs`
- `service_start`
- `service_stop`

Starting, stopping and logs correspond to `service_start`, `service_stop` and `service_logs`. The remaining three, by their names, create a service, get one and list services. With six tools, services form the largest group among the eighteen tools that the Sprites listing shows.